**Where does `plugin.json` live, and how long can its text be?**

*I left `plugin.json` at the root of my plugin, and marketing wrote a 700-character blurb for it. Will that go through?*

Both need changing. The Claude Enterprise Plugins API looks for the manifest, the file that describes the plugin, at `.claude-plugin/plugin.json`, and each upload must contain exactly one. The manifest has to declare a `name`.

Three fields have length caps:

| Field | Maximum |
| --- | --- |
| `name` | 64 characters |
| `displayName` | 64 characters |
| `description` | 500 characters |

Move the file into `.claude-plugin/` and cut the blurb by at least 200 characters before using it as `description`. These rules cover new plugins and new versions alike.